Someone learning to build with Claude on Google Cloud's Vertex AI can follow a path that opens with API access, continues through evaluating prompts and engineering them, then turns to tool use, Retrieval Augmented Generation and features of Claude. The last two topics are the Model Context Protocol and agents and workflows, and a Final assessment closes the sequence. Claude Academy offers these eight modules as its "Claude on Google Cloud" course.